Before budgeting Opus traffic on Amazon Bedrock (bedrock-runtime), a developer may want an input token estimate for each Messages API prompt. That estimate can be had there for Opus versions 4.5 and 4.6, meaning Claude Opus 4.5 and Claude Opus 4.6, and for no other Opus model. The feature is token counting, and on bedrock-runtime the route to it is the `CountTokens` API that Amazon Bedrock provides.